**How does Claude in Slack get into our tools? Do we put API keys inside its sandbox?**

No, the keys stay outside it. In Claude Tag, an admin gives Claude connections to your organization's tools, and each connection holds that service's credentials. Agent Proxy is the component that attaches those credentials to requests at the network boundary, outside the sandbox where the session runs. Avoid passing secrets as environment variables: values set on the environment are readable in every session on it, so ask an admin to add secrets as connections instead. This credential handling is one of the parts Claude Tag provides that you would otherwise build for a Slack bot on the Claude API.